Two sessions at a fintech startup each lost a branch to routine cleanup. One failed and the other kept going, and Rafael, the engineering lead, wants to know why.

Both ran in Claude Code self-hosted environments (public beta on Team and Enterprise plans), where runners inside the company network execute cloud sessions. The outcome depends on the role of the repository whose branch was deleted. The first session pushes its results to that repository, and there a deleted branch fails the session. The second session only reads from the affected repository, so the runner skipped it and continued on the remaining ones.

Skipping has one limit: the runner fails the session when skipping would leave it with no repository at all. Before v2.1.228, such a session started in an empty directory.